Testers of a meditation app say that its Spanish session scripts, generated with Claude, are understandable but stiff. The developer's prompt is a single line, and she is considering a second tool to polish the output.

Prompting is a lever that she already has. General prompt engineering techniques can be applied to improve the quality of Claude's multilingual output, so the guidance in Anthropic's Prompt engineering overview is relevant to Spanish scripts as well as English ones.

Some language-specific practices go along with it. Explicitly stating the input and output languages improves reliability, even though Claude can detect the target language automatically. For more fluent text, the prompt can ask for "idiomatic speech as if it were a native speaker." Effective communication also often needs cultural and regional awareness beyond pure translation, so she should consider which Spanish-speaking listeners the scripts are for when she rewrites the system prompt.